Printing a CA fingerprint for a Claude Enterprise MCP tunnel is done one install at a time, and each install is addressed by its own identifiers. On Helm, those are the install's name and its cluster context. On Docker Compose, the identifier is the install's deployment directory. A host that was added to an existing deployment uses the certificate authority (CA) of its first host.